The operations director of a payroll software vendor asks for one headline number: how often does the new Claude-based router get a ticket to the right people straight away? The developer has been counting any ticket that eventually reached the correct desk, which flatters the result.

The standard metric is routing accuracy. It counts only tickets correctly assigned to the appropriate team or individual on the first try, and is typically expressed as a percentage of total tickets. A ticket that bounced from billing to the tax team before landing does not count as correct.

Industry benchmarks often aim for 90–95 percent, though the figure can vary with the complexity of the support structure. The metric can be useful whether or not a large language model does the routing, so the vendor can compute it for the old process too and compare.